Nadia, a facilities developer, wrote her first MCP tool by handing back whatever the company's `GET /rooms` endpoint returned. Each room came with its floor and cost center, although people were only asking Claude for a free room with enough seats.

Everything an MCP tool returns goes into Claude's context, so fields that Claude doesn't need only take up space. A tool should pick out the fields that its task calls for and leave the rest of the API response out. Nadia trims `find_available_rooms` so that a search for a room for six people at 10 a.m. returns:

```json
{"available_rooms": [{"id": 3, "name": "Room 215", "seats": 12}]}
```

The floor and cost center are gone. The `id` stays because the separate `book_room` tool takes an id from `find_available_rooms` when it books a room.